"Why does this test keep failing?" and "Fix this failing test" call for different responses from an autonomous agent. The question should get findings and no fix until the user requests one, as should a described problem or thinking out loud. The request should get action: reversible steps that follow from it proceed unasked, with a halt only for destructive actions or real scope changes that belong to the user. Both rules are written into the autonomy block, Anthropic's system prompt text for Claude Fable 5.1.